**Why a connector sign-in with Claude involves two requests**

Two separate questions get answered when someone signs up for an MCP connector with their Claude account. Claude asks the developer's authorization server for access to the person's account, as part of the OAuth flow that connects Claude to that server. Inside that flow, the authorization server asks `auth.claude.com` who the person is. For this inner exchange the developer's server is the client and Anthropic is the provider, and the protocol is OpenID Connect (OIDC). The Claude sign-in option built on it is in beta.